**Putting a PNG or JPEG into a user message for Claude**

Once a picture has been encoded as a base64 string, Claude also needs a label for its format. The Claude Cookbook notebook on vision best practices (May 8, 2024) writes `image/png` for a .png file and `image/jpeg` for a .jpg file. That label is the `media_type`, and it sits beside `"type": "base64"` and `data` in a `source` object. With the Anthropic Python SDK, the wrapper around all of it is a user-message content block of type `image`.

```python
import base64

with open("../images/best_practices/table.png", "rb") as f:
    data = base64.b64encode(f.read()).decode("utf-8")

message = {
    "role": "user",
    "content": [
        {
            "type": "image",
            "source": {"type": "base64", "media_type": "image/png", "data": data},
        },
    ],
}
```